Claude for PowerPoint is an add-in that brings Claude into a PowerPoint deck. It can pull in data from outside sources and help a user analyze that data directly in the presentation. Claude surfaces insights from the raw information and turns them into presentation-ready findings, and the user does not have to switch between tools to get there. Outside material arrives either as uploaded files or through connectors, which are integrations with other tools.